`onCameraControlRequestResult` is a callback of the Zoom Meeting SDK's `IMeetingVideoCtrlEvent` that reports what happened to the app's own request to control a remote camera. It receives a user ID and a `CameraControlRequestResult`. `CameraControlRequestResult_Approve` means the request was approved and the camera can now be controlled. `CameraControlRequestResult_Decline` means the request was declined, and `CameraControlRequestResult_Revoke` means control was revoked. The Zoom plugin's Windows Meeting SDK guide handles them with a switch:

```cpp
void onCameraControlRequestResult(
    unsigned int userId,
    CameraControlRequestResult result) override
{
    switch (result) {
        case CameraControlRequestResult_Approve:
            // Our request was approved - can now control camera
            break;
        case CameraControlRequestResult_Decline:
            // Our request was declined
            break;
        case CameraControlRequestResult_Revoke:
            // Our control was revoked
            break;
    }
}
```